A site reliability engineer is curious whether anyone plans to leave a model in charge of server systems for more than an afternoon. As of Anthropic's July 17, 2026 customer story, Cursor engineer Nate Schmidt was still looking for Claude Fable 5's limits, and this was his next experiment: days-to-weeks runs to see how long the model can manage a back-end system unattended. The runs were planned at that date, so the story reports no result. Inside Cursor, the team was already using Claude Fable 5 in two ways. It hunted performance bottlenecks and user pain points proactively rather than waiting for reports, and it helped build more sophisticated, closer-to-reality eval environments for measuring whatever comes next.